**Picking a chart tool version for a recent GKE cluster**

Operators whose Google Kubernetes Engine (GKE) cluster runs 1.36.3-gke.1767000 or later should check which Helm is on the upgrade machine before moving self-hosted Claude Managed Agents to 0.20.0. The sandbox chart can reject early Helm 4 releases there, starting at 4.0.0 and ending at 4.1.0. A machine with 4.1.0 falls in that range and needs a change. The versions to use are Helm 3, or Helm 4.1.1 and newer.